**Q: I believe the Zoom plugin's Linux bot example uses exponential backoff for every retry, including the first join. True?**

A: No, the C++ `BotConfig` struct in the Meeting SDK Bot (Linux) guide of the partner-built Zoom plugin for Claude (anthropics/knowledge-work-plugins) uses two strategies. Join retries, which wait for the owner to be present, default to 5 attempts at a constant 60-second interval. Exponential backoff, where the delay doubles each time, applies to mid-meeting reconnection after network failures. That defaults to 3 attempts from a 2-second base delay, giving 2s, 4s and 8s. The relevant fields are:

```cpp
int join_retry_attempts = 5;
int join_retry_interval_ms = 60000;
int reconnect_max_attempts = 3;
int reconnect_base_delay_ms = 2000;
```